**Our tenant admin and our organization both uploaded a plugin with the same name in Claude for Government. Which one do our people get?**

Your organization's copy wins for your organization's members. Claude for Government lets plugins be added at two levels, tenant and organization. Anything the tenant adds flows down to every organization, and you'll find it on your organization's **Plugins** card under **From levels above**.

When an organization adds a plugin whose name matches a tenant plugin, the organization's plugin takes priority. That override is limited to the members of the organization that added it.